A solo game developer has several Claude Code sessions open and lets one of them, in the Code tab of Claude Desktop, pass messages to the others. He recalls that it used to stop after ten messages and wait for him, and he wants to know how far it goes now.

Claude Code 2.1.321 raised that number from 10 to 20. A Claude Desktop Code tab session can send 20 messages to the user's other sessions before it waits for the user to type again. The limit still exists; only its size changed. When his coordinating session goes quiet after the twentieth message, it is waiting for him, and what it waits for is that he types again. On earlier versions the same pause arrived after 10 messages.